**The leftover folder turns out to be a link**

After replacing the settings folder on a host for Claude Desktop SSH remote sessions, Lucía wants to clear away `/etc/claude-desktop-ssh.old`, the name under which the swap kept the old folder. Before locking or deleting anything, she checks what it is:

```bash
ls -ld /etc/claude-desktop-ssh.old
```

The output shows a link rather than a real folder. For that case, cleanup is a single command, run as root:

```bash
rm /etc/claude-desktop-ssh.old
```

The path must have no slash at the end, so she checks it before pressing Enter. Lucía then skips the remaining removal steps, which are closing the folder to other accounts, unmounting what is under it, and running `rm -rf` after a restart. Those steps apply only when the old folder isn't a link.